**Claude Code managed settings and an Admin API error in the Anthropic C# SDK**

Claude Code managed settings joined the Admin API in the Anthropic C# SDK on 2026-11-19, with release 13.11.0. In that release the Admin API plugin methods also picked up an error that the Admin API write methods had carried since 13.7.0, published ten days earlier on 2026-11-09. The error shared by those two groups of methods is `sandbox_egress_restricted`.